A developer runs a newsletter-drafting assistant on Claude Managed Agents, with one vault per writer. A vault is the collection of third-party credentials registered for one end user. Her admin screen shows every writer's vault, but three she retired last month have vanished from it, and she suspects they were wiped.

If she archived them, the records still exist. List calls for vaults, and for the credentials inside a vault, leave archived records out by default. Passing `include_archived=true` on the list request brings them back alongside the active ones.

Two other properties of these lists shape her screen. Results are paginated, so she has to fetch further pages to see everything, and they arrive newest first, so recently created vaults sit at the top. Vaults are in beta and need the header `managed-agents-2026-04-01`.